So that a customer can fix a wrong guess in a single word, a shopping plan can state its assumptions openly and in round numbers: "no budget given, so mid-range picks", or "sized for two". An assumption of this kind stands in for any of five planning facts that neither the request nor the customer profile supplies, namely the goal, the people involved, the place, the ready-by time and the budget. Claude gets this instruction from the `planning-goals` skill in Anthropic's anthropics/commerce-agents repository.